An engineering lead looks after three apps that run inside Zoom: one in production that must not break, one ordinary internal tool, and one that changes every week. He wants a rule for how tightly each should be tied to a release of the Zoom Apps SDK, the `@zoom/appssdk` package. The migration guide in the Zoom plugin's zoom-apps-sdk skill (GitHub repository anthropics/knowledge-work-plugins) describes three ways to pin the version in package.json.

Exact pinning, written `"0.16.26"`, has the lowest risk and is meant for production apps and critical stability. Patch pinning, written `"~0.16.26"`, has low risk and suits most apps. Minor pinning, written `"^0.16.26"`, has medium risk and is meant for active development.

Matching these to his projects, he pins the production app exactly, gives the internal tool the tilde form, and uses the caret form for the app that is still changing weekly.